**Q: I've wired up custom mic and video through the session context in the Zoom Video SDK for Linux. My impression is that custom share content is the odd one out and goes through a helper call. Correct?**

Correct. In the Zoom plugin's singleton-hierarchy guide, a custom share source is injected through the share helper, the object that controls your own screen share, with `getShareHelper()->startSharingExternalSource(source)`. The other three kinds of injection are fields on the session context: `virtualAudioMic` for microphone audio, `externalVideoSource` for video and `virtualAudioSpeaker` for the virtual speaker. The `source` argument in the guide's sample is an `IZoomVideoSDKShareSource*` that points to your own class.

```cpp
IZoomVideoSDKShareHelper* share = sdk->getShareHelper();
IZoomVideoSDKShareSource* source = new MyShareSource();
share->startSharingExternalSource(source);
```